Which setting replaces "thinking off" when an integration moves to Claude Sonnet 5.5? The one to switch to is the model's minimum thinking setting, which runs it with no thinking up front. Check the effort level before switching, because the Claude API allows this setting only at `high` or below and answers with a 400 error if effort is `xhigh` or `max`. The request field is `thinking: {"type": "between_tools"}`.